**Asking a follow-up that builds on the first answer**

By the time a follow-up is sent, the request should hold three messages: the first question, Claude's answer and the new question. The Python code below assumes three self-written helpers. `add_user_message` and `add_assistant_message` append a message with the matching role, and `chat` passes the list to `client.converse` and returns the reply text.

```python
messages = []
add_user_message(messages, "What's 1+1?")
answer = chat(messages)
add_assistant_message(messages, answer)
add_user_message(messages, "And 3 more added to that?")
answer = chat(messages)
```

Appending the answer between the two `chat(messages)` calls keeps Claude's own reply in the history. This sequence is the multi-turn conversation pattern for Claude on Amazon Bedrock.